At a hair salon, the receptionist has been asked to help set up an automated phone agent. Answering questions is not enough for her: she wants it to put appointments on the calendar, send a text, and hand difficult callers to a person. Her question is which of these she could manage from Claude.

Synthflow, a service for AI voice agents that make and take phone calls, refers to such abilities as actions. The Synthflow connector in the Claude marketplace can manage five kinds: SMS, call transfers, bookings, custom API calls and data extraction. Her three wishes line up with bookings, SMS and call transfers. The remaining two, custom API calls and data extraction, are managed through the same connector, which brings the salon's Synthflow workspace into the assistant.